Half of a student's question goes unanswered in a language school's booking bot. Asked "Which Italian teachers are free Tuesday, and what does a ten-lesson pack cost?", the code runs the first lookup that `claude-sonnet-5-5` requests and ignores anything after it. The developer assumed that several requests at once had to be switched on first.

In the Claude API, parallel tool use is the default behavior: on supported models, including `claude-sonnet-5-5`, Claude may call more than one tool in a single response without any opt-in. The booking bot should therefore treat every response as possibly holding several `tool_use` blocks (Claude's tool requests), run each one, and return a `tool_result` for each in the next user message. Parallel tool use can also be disabled when an application needs that.